"Where does it say that?" is the note a podcast network's lawyer leaves on every digest of a hosting or advertising contract. The digests come from an assistant's manual notes, which carry no references, so she rereads the full contract anyway.

Her objection is well founded. In legal summaries, proper attribution and citation are crucial for credibility and for compliance with legal standards. A need for precise citations is therefore one of the key indicators for choosing a large language model such as Claude for legal summarization. Claude can be prompted to include accurate citations for all the legal points it references.

The network's developer moves the digests to Claude and adds the instruction to the prompt: "For each legal point in the summary, cite where in the contract it appears." The lawyer can then review and verify each statement against the cited passage.